A site reliability engineer named Tomás is staring at a postmortem for a checkout failure that touched several services. He needs something that can follow the trail for a long stretch without him redirecting it every few minutes.

Anthropic positions Claude Opus 5.6 for this kind of job. According to Anthropic, Opus 5.6 can work for hours with little steering on complex tasks, meaning it needs few corrections or new instructions from the person running it. The two examples Anthropic gives are auditing a large codebase and tracing an outage to its root cause, and the second matches what Tomás faces. If he calls the model through the Claude Platform, he uses the ID `claude-opus-5-6`. On a paid plan he can also reach Opus 5.6 in Claude Code or the Claude apps.